**Three ways a session can become unrecoverable, and the settings behind them**

Some outcomes on a self-hosted Claude Managed Agents server last for the rest of a session's life. Review these settings with that in mind.

**1. A refused system message.** With `system_message_supported: true` in a model's `models.settings` entry, sessions on that model accept `system.message` events. Confirm beforehand that your inference provider accepts a message with the `system` role on that model. When the provider refuses it, every later turn fails in each session that received the event, and those failures continue after you set the field to `false`.

**2. An oversized thread.** The server reads at most `limits.max_event_read_bytes` (`CMA_LIMITS__MAX_EVENT_READ_BYTES`) of one thread's events into memory, and a turn that reads more ends the session for good. The default, `0`, bases the limit on the container's memory limit. Check the startup log's `event read limit` line for the actual number.

**3. An oversized model call.** One call holds up to `limits.max_model_request_bytes` (`CMA_LIMITS__MAX_MODEL_REQUEST_BYTES`) of messages, 64 MiB (`67108864`) by default. Images and PDFs are dropped first, summarizing comes next, and the session ends permanently if neither is enough. Raise this only for a model gateway that accepts larger calls.

Both byte limits should stay at 1 MiB or above if you change them.

While checking what a model accepts, look at two neighboring fields. `forced_tool_choice_supported` covers requests that force one tool, which the server sends only to run a `web_search` or `web_fetch` call; `false` means that it never forces a tool on the model. `inference_geo_supported` records whether the model accepts `inference_geo`.